**Claude Sonnet 5.6 and where the instruction goes**

Claude Sonnet 5.6 is sensitive to ordering when a question asks it for only a number. In a Claude API request of that kind, the application's instruction should come first in the user message, with the question following it. Without that arrangement, Claude Sonnet 5.6 might miscalculate. The advice concerns the user message and applies to questions whose answer is a number and nothing more.